**When another session's inbox throws a message away**

One Claude Code session can message another session of yours on the same machine, and the receiving inbox may discard what arrives before Claude in that session has read it. The report identifies the recipient by address, for instance `uds:/tmp/cc-socks/13605.sock`, and appends the recipient's reason after a dash if one was given. Several discards can share one report, in which case the wording is plural, as in `Cross-session messages (12) were dropped`. For a single message, the report begins `Cross-session message was dropped at the recipient session's inbox`.